**Seeing from the terminal whether Claude Code needs you**

Someone who leaves Claude Code on a task may want the terminal itself to indicate whether it is still busy, has paused for their input, or has finished. Version 2.1.295 of Claude Code (October 8, 2026) made this possible for terminals that implement the right protocol. That protocol is OSC 7501, which goes by the name Program Status Protocol, and the terminal has to support it for the status to appear.